**The Community label in the Claude directory**

Community is the label that a connector carries by default when it is published in the Claude directory. Passing review and going live therefore does not make a listing Verified. Verified is a different label, and connector verification is the process by which a listing gets it. An author whose connector has just been published should expect to see Community on the listing.